**Q: Fastest way to fix one part of a figure in Claude Science?**

Click that part of the figure and tell Claude what you want changed. That is how Claude Science, the beta scientific research toolset in Claude, gets figures ready to publish: you point at the element and give the instruction, and Claude makes the edit.

If you want to look around in the data and not only polish a figure, Claude Science also has interactive viewers. In them you can explore cell types, gene expression and proteins. Claude Science needs a Pro, Max, Ultra, Team or Enterprise plan.